`anthropic_beta_spend_limit`, the resource for a cap on metered spend for one scope and period in the public-beta Anthropic Terraform provider, supports import. The `terraform import` command takes the resource address followed by the spend limit ID, which is the limit's unique tagged ID of the form `spl_...`. With a resource named `example_beta_spend_limit`, the command looks like this:

```shell
terraform import anthropic_beta_spend_limit.example_beta_spend_limit '<spend_limit_id>'
```